To tell its own uploads from Anthropic's ready-made add-ons, a tattoo studio's booking backend checks whether each ID begins with `skill_`. The add-ons are Agent Skills, which are folders of instructions, scripts and resources for Claude, and the Claude API states their type directly, so the string check can go.

Every Skill returned by the List Skills call reports its type in `skill.source.type`. The call also accepts a `source` parameter that filters results by skill type, so `source="custom"` returns only the Skills that were uploaded to the workspace. In the Python SDK:

```python
client = anthropic.Anthropic()

# Label each Skill with its type
for skill in client.skills.list():
    print(f"{skill.display_name}: {skill.source.type}")

# Ask for custom Skills only
custom_skills = client.skills.list(source="custom")
```

Without the filter, the results cover both pre-built and custom Skills. The List Skills API supports pagination as well.